After announcing a new skill at an all-hands meeting, an internal communications lead wants to know how many people switched it on. Her analyst queried a two-week range split by team and got an empty value.

The field in question is `enable_count` in the Claude API's Get Skill Usage endpoint (beta; Claude Enterprise plan; `read:analytics` key scope). It counts distinct accounts that enabled the skill on the requested day, org-wide and for claude.ai only, as the skill analog of plugin `install_count`.

It is null when enable reporting is not enabled for the organization, and when `group_by[]` or `filter[]` scopes the request to `user_id`, `rbac_group_id` or `product`. It is also null in date-range rollup mode (`starting_date`/`ending_date`), because summing days would double-count members who enable the skill more than once across them. The analyst should request single days without those scopes:

```
GET /v1/organizations/analytics/skills?date=2026-05-12
```